# Symptom or root cause: a comparison

In Anthropic's Claude for Manufacturing plugin, the root-cause-capa skill sets a stopping rule for investigations. Claude is told to keep pushing beyond the first explanation until it reaches something that a system-level change could prevent. The skill's reference document shows the difference with three pairs:

| Symptom | Root cause underneath it |
|---|---|
| The operator misread the print | Two revisions were in circulation and the shop copy was uncontrolled |
| The tool was worn | The tool-change interval was set for a different material |
| The gage read wrong | Calibration lapsed and nothing flagged it |

The two columns answer different questions. A symptom identifies whom to talk to. A root cause identifies what has to change so that the problem cannot occur again.

Reading across the rows shows the shift. The misread print points at a person, whereas the uncontrolled shop copy points at how revisions are handled. Wear describes the state of one tool, and the interval chosen for another material is a setting that can be corrected. A wrong reading concerns one gage, while a lapse that nothing flagged is a gap in the calibration process.

The right-hand column feeds the 8D, the eight-discipline report that the skill drafts. Its seventh discipline, D7 (Prevent recurrence), holds the system-level change that keeps the whole class of problem from returning. D5, the chosen corrective actions, fixes the problem at hand, and D7 stops the class. The reference's examples of D7 changes include incoming hardness verification on a material, a controlled-print process and a calibration alarm that actually fires. An analysis that ended in the left-hand column would leave D7 without what it needs.